# Hooks and MCP servers in Claude Code plugins compared

Two kinds of Claude Code plugin component are configured in JSON: hooks, which are event handlers, and MCP server definitions. The plugin-structure skill in Anthropic's plugin-dev plugin describes them in parallel terms.

| | Hooks | MCP servers |
|---|---|---|
| Dedicated file | `hooks/hooks.json` | `.mcp.json` at the plugin root |
| Alternative location | Inline in `plugin.json` | Inline in `plugin.json` |
| When the plugin is enabled | They register automatically | They start automatically |
| In use | They execute in response to Claude Code events | They integrate with Claude Code's tool system |

Both can be written inline in `plugin.json`, the plugin manifest, but the skill advises using inline configuration only for simple cases. Its wider recommendation is a lean manifest that specifies custom paths only when necessary and leaves standard layouts to auto-discovery, the process by which Claude Code finds components in their default locations.

The skill's MCP example nests each named server under an `mcpServers` key, with `command`, `args` and `env` fields:

```json
{
  "mcpServers": {
    "server-name": {
      "command": "node",
      "args": ["${CLAUDE_PLUGIN_ROOT}/servers/server.js"],
      "env": {
        "API_KEY": "${API_KEY}"
      }
    }
  }
}
```

Paths work the same way for both components. Their JSON fields accept the `${CLAUDE_PLUGIN_ROOT}` variable for files inside the plugin, as in `"command": "${CLAUDE_PLUGIN_ROOT}/scripts/tool.sh"`. That variable also works in command, agent and skill files, and scripts that get executed see it as an environment variable, so a shell script can run `source "${CLAUDE_PLUGIN_ROOT}/lib/common.sh"`.